**`runner.compactBeforeNextTurn()` basics (Anthropic TypeScript SDK)**

`compactBeforeNextTurn()` tells the beta tool runner to compact the conversation on your behalf, meaning that it fetches a summary and uses it in place of the message history. The feature depends on the `compact-2026-09-04` beta, and the runner does not add it, so list it in `betas` when calling `toolRunner()`. The loop below calls the method once a message reports more than 100,000 input tokens, with `searchDocsTool` as a runnable tool.

```ts
const runner = anthropic.beta.messages.toolRunner({
  model: 'claude-sonnet-5-6',
  max_tokens: 1000,
  betas: ['compact-2026-09-04'],
  messages: [{ role: 'user', content: 'Find every page that mentions rate limits.' }],
  tools: [searchDocsTool],
});

for await (const message of runner) {
  if (message.usage.input_tokens > 100_000) {
    runner.compactBeforeNextTurn();
  }
}
```